Any `/claude-api` command extracts `shared/evals/report/build-report-lite.mjs`, the lite eval report builder, together with the claude-api skill's guides. That makes it the first of two steps for a teammate whose committed eval contains no builder. The second step runs the builder with `node` against the eval's flow directory, which regenerates `report.html`:

```bash
R="<base directory>/shared/evals/report"
B="$R/build-report.mjs"; [ -f "$B" ] || B="$R/build-report-lite.mjs"
node "$B" .claude/hillclimb/<flow>/
```

Here `<base directory>` is the "Base directory for this skill" shown when the skill loads, and the second line falls back to the lite builder when `build-report.mjs` is absent.